Last time someone ran a speed experiment on a weather-briefing service for sailors, a trial value ended up in the main configuration and rode along in a commit. The developer, whose service calls the Claude API, wants the next round of experiments kept contained.

`/claude-api latency-optimize` has a ground rule for this. A setting that is only being measured lives in a test runner or behind a flag, so trying a value does not turn it into the service's normal behavior. Version control is guarded too: nothing is committed, and no branch is switched, without asking the user first.

Even a broad request like "find what you can" leaves those limits in place. It allows uncommitted edits to the working tree, and the developer is still asked before any commit or branch switch happens.